# Habits to drop when setting up CMEK on Claude Platform on AWS

Some reasonable-looking moves are wrong when you attach a customer-managed encryption key (CMEK), an AWS KMS key in your own AWS account, to a workspace on Claude Platform on AWS.

**Following the first CMEK instructions that mention AWS.** The Claude Console sidebar tells you which procedure applies. **Account managed by AWS** in the sidebar means the Claude Platform on AWS procedure, where you create the key in your AWS account and attach it to a workspace. Without that label, "Set up CMEK with AWS KMS" is the one to follow.

**Treating the service principal's name as enough scoping.** The key policy grants access to `aws-external-anthropic.amazonaws.com`, and that one principal serves every organization on the platform. What ties its access to workspaces in your organization's AWS account is the `aws:SourceArn` condition:

```json
"ArnLike": {
  "aws:SourceArn": "arn:aws:aws-external-anthropic:*:<AWS_ACCOUNT_ID>:workspace/*"
}
```

**Conditioning only the statement that encrypts and decrypts.** Two statements name the service principal, one for cryptographic actions and one for `kms:DescribeKey`. The condition above belongs on each of them.

**Pairing `aws:SourceArn` with `aws:SourceAccount`.** Anthropic's calls to your key carry the source ARN only, so `aws:SourceAccount` shouldn't be added.

**Restricting by network address.** IP-based restrictions don't belong in this key policy.

**Pasting a principal name that someone sent you.** Use the name that Anthropic publishes, shown above, and never one delivered by email or chat.